**Managing environment keys with or without a port-forward**

How you reach a self-hosted Claude Managed Agents server decides the setup for key administration. Through `http://127.0.0.1:8400`, leave the port-forward running in one terminal and work in a second one where `ANTHROPIC_API_KEY` holds the server API key. Through another address, skip the port-forward. Either way the admin CLI call has this shape:

```bash
echo "$ANTHROPIC_API_KEY" | ./cma-server-admin <command> \
  -base-url <address> -env <environment-id> -key-file -
```

The address goes in `-base-url`, the environment's ID in `-env`, and the piped key arrives through `-key-file -`.